Amazon Bedrock and Amazon Bedrock (bedrock-runtime) are two offerings with different model lists for Claude's computer use tool, which controls a desktop through the Messages API. Among non-beta models, they compare as follows.

| Listed on | Models |
| --- | --- |
| bedrock-runtime only | Claude Fable 5.2, Mythos 5.2, Opus 5.6, Sonnet 5.6 |
| Amazon Bedrock only | Claude Mythos 5 |
| Both | Claude Fable 5.1, Fable 5, Mythos 5.1, Opus 5.5, Opus 5, Opus 4.8, Sonnet 5.5, Sonnet 5, Haiku 5.5 |

That gives ten available models on Amazon Bedrock and thirteen on bedrock-runtime.